**Reading a raw Bedrock request: which model, which API version?**

Given a cURL command for Claude on Amazon Bedrock, you can identify the model from the address and the API version from the payload.

```bash
curl https://bedrock-runtime.us-west-2.amazonaws.com/model/global.anthropic.claude-opus-5-6/invoke \
  --aws-sigv4 "aws:amz:us-west-2:bedrock" \
  -u "$AWS_ACCESS_KEY_ID:$AWS_SECRET_ACCESS_KEY" \
  -H "x-amz-security-token: $AWS_SESSION_TOKEN" \
  -H "content-type: application/json" \
  -d '{
    "anthropic_version": "bedrock-2023-05-31",
    "max_tokens": 1024,
    "messages": [{"role": "user", "content": "List four rivers."}]
  }'
```

Between `/model/` and `/invoke` stands `global.anthropic.claude-opus-5-6`, the inference profile ID for Claude Opus 5.6, a model with a data retention requirement to meet first. The `content-type` header declares JSON. The version, `bedrock-2023-05-31`, appears beside `max_tokens` and `messages` under the field `anthropic_version`.